**Finance wants every Claude Sonnet 5 line item on one sheet. What goes on it?**

Five rates and one discount. All rates are per million tokens (MTok):

| Item | Claude Sonnet 5 price |
| --- | --- |
| Input | $2 |
| Output | $10 |
| 5-minute cache write | $2.50 |
| 1-hour cache write | $4 |
| Cache read | $0.20 |

The three cache rows relate to prompt caching. The discount comes from the Batch API, which takes 50% off input and output, bringing them to $1 and $5 per MTok. Label the sheet with the model name, because cache read pricing differs from one Claude model to another.